**Q: Do I have to choose between caching a big fixed system prompt and adding a last-minute instruction? A full TypeScript example would help.**

A single Claude API request can do both, provided the model supports mid-conversation system messages (`role: "system"` entries inside `messages`). Unsupported models return a 400. Put the unchanging prompt in the top-level `system` array with a `cache_control` marker, and add the late instruction after the user's message. The call is the regular `client.messages.create` in the TypeScript SDK, with no beta header.

```typescript
const response = await client.messages.create({
  model: MODEL_ID, // must support mid-conversation system messages
  max_tokens: 16000,
  system: [
    { type: "text", text: STABLE_SYSTEM, cache_control: { type: "ephemeral" } },
  ],
  messages: [
    ...history,
    { role: "user", content: userMessage },
    { role: "system", content: "Terse mode enabled - keep responses under 40 words." },
  ],
});
```

Because `STABLE_SYSTEM` is untouched, its cached prefix is preserved.